**Claude Tag read and save rules by location**

Claude Tag memory follows different rules depending on where in Slack Claude is working. Channel notes apply to one channel, and workspace notes apply across the workspace.

- Public channel: Claude reads that channel's notes and the workspace notes. It saves to the channel's notes, or to the workspace notes for something that applies workspace-wide.
- Private channel: Claude reads that channel's notes plus the workspace notes, which are read-only there. It saves only to that channel's notes.
- Group DM: Claude reads and saves only that group DM's notes.

Other workspaces stay separate.